**How is `guest_policy` written in Terraform for Claude Tag? Same object as in the API?**

Not the same. Claude Tag settings that are objects in the API, `guest_policy` among them, take a different form in the Anthropic Terraform provider, so knowing the API shape doesn't tell you what to write in a resource block.

Look the form up in the Terraform Registry, which lists each resource's arguments and attributes for the `anthropics/anthropic` provider: https://registry.terraform.io/providers/anthropics/anthropic/latest/docs. Check there for any setting that the API represents as an object. Note too that the Claude Tag API is in beta and limited to Claude Enterprise organizations.